Anthropic's Python example of background compaction (beta, Claude API) issues two kinds of requests that share most settings. Conversation turns and the compaction request both use Claude Opus 5.6, the same `system` prompt and the same beta. They differ in `max_tokens` and in the `compaction` parameter, which only the summary request passes.

```python
# Conversation turn
response = client.beta.messages.create(
    model="claude-opus-5-6",
    max_tokens=8192,
    system=SYSTEM,
    betas=["compact-2026-09-04"],
    messages=history,
)

# Compaction request
pending = executor.submit(
    client.beta.messages.create,
    model="claude-opus-5-6",
    max_tokens=16000,
    system=SYSTEM,
    betas=["compact-2026-09-04"],
    messages=history.copy(),
    compaction={"type": "summarize"},
)
```